**Q: I hit `url_not_in_prior_context`, put the link in a message, and the fetch still fails. It's a link that bounces somewhere else when I open it in a browser.**

Your first step was correct. On self-hosted Claude Managed Agents, the `web_fetch` tool accepts URLs only from certain sources, and `url_not_in_prior_context` is fixed by having your client send the URL in a user message.

The redirect is the thing to check next. When a fetch keeps failing after you've supplied the URL, find out whether the page redirects to another site. If it does, find the address where it ends up and have your client send that final URL in a user message in place of the original link.